A live chat widget for a bike shop streams replies from `claude-opus-5-5` and needs to decide, mid-stream, when to show a status line before an order lookup.

Progress updates (beta) are notes Claude writes before tool calls. One streams as a `thinking` block: `thinking_delta` events, then a `signature_delta`, all before the tool call's block opens.

```sse
event: content_block_start
data: {"type":"content_block_start","index":1,"content_block":{"type":"thinking","thinking":"","signature":""}}

event: content_block_delta
data: {"type":"content_block_delta","index":1,"delta":{"type":"thinking_delta","thinking":"Found the customer. Checking the order status."}}

event: content_block_delta
data: {"type":"content_block_delta","index":1,"delta":{"type":"signature_delta","signature":"Es8CCkYICxIM..."}}
```

The opening event has empty text, so it doesn't identify the block. With `display: "updates"` and the `thinking-display-updates-2026-08-18` beta, treat a block as an update once one of its deltas has text. A pause of several seconds before an update is normal, so the widget shouldn't report it as a stall.